**Worked example: one MCP subscription on STDIO, from start to shutdown**

An editor talks to a local Model Context Protocol (MCP) server over STDIO, following SEP-2575 ("Make MCP Stateless", Final, created 2025-06-18; a historical record that later specification changes may supersede). It wants updates for one file and changes to the prompt list.

The old `resources/subscribe` RPC has been replaced by the `resourceSubscriptions` array, so the editor sends a `SubscriptionsListenRequest`, which opens a long-lived notification channel. It carries three `_meta` fields and the required `notifications` object:

```json
{
  "jsonrpc": "2.0",
  "id": 7,
  "method": "subscriptions/listen",
  "params": {
    "_meta": {
      "io.modelcontextprotocol/protocolVersion": "<protocol version>",
      "io.modelcontextprotocol/clientInfo": { "name": "editor", "version": "2.1" },
      "io.modelcontextprotocol/clientCapabilities": {}
    },
    "notifications": {
      "promptsListChanged": true,
      "resourceSubscriptions": ["file:///project/notes.md"]
    }
  }
}
```

This server has no prompts. It first sends a `SubscriptionsAcknowledgedNotification` with method `notifications/subscriptions/acknowledged`, and the `notifications` param keeps only what the server supports and will honor:

```json
{ "resourceSubscriptions": ["file:///project/notes.md"] }
```

The editor can now expect `notifications/resources/updated` for that URI, and no prompt list changes.

Later the editor starts a tool call with ID 8 and the user aborts it. STDIO is one shared channel with no separate stream for request 8, so the editor MUST send `notifications/cancelled` referencing ID 8.

Finally the server shuts down and tears down the subscription. The same notification now travels the other way: the server MUST send `notifications/cancelled` referencing ID 7, the subscription's request ID. On HTTP, it would have to close the server-sent events (SSE) stream instead.